When domain allowances from non-managed settings sources should be disregarded, the switch has to be placed in Claude Code's managed settings. Turning it on there causes two things from those other sources to be ignored: `allowedDomains` lists and `WebFetch(domain:...)` allow rules. The switch is `allowManagedDomainsOnly`, a boolean whose default is `False`. It shows up among the keys of `SandboxNetworkConfig` in the Python Agent SDK, yet a value supplied via SDK options such as `ClaudeAgentOptions` has no effect.